**Agents in a Claude plugin**

Agents are specialists that Claude can delegate part of a task to, and they're an optional piece of a Claude plugin. Support depends on where the plugin is used. Cowork runs a plugin's agents, and so does Claude Code. Chat skips them, with one exception: a conversation with the unified Claude experience.